**`cleanupPeriodDays` in Claude Code**

`cleanupPeriodDays` adjusts how long Claude Code clients keep session transcripts on the local machine. The default period is 30 days. The transcripts are stored in plaintext under `~/.claude/projects/`, and they exist so that sessions can be resumed. One exception applies: a session that was started or most recently continued in Claude Desktop or Cowork has its transcript exempt from that time limit by default.